**Two texts to write for a delegated researcher**

One text has to say what kind of helper this is and what to hand it. A second has to keep the helper on the assigned question and make it back every claim with a source URL or file path. When defining a research worker in Claude Managed Agents (beta), the first text goes in `description` and the second in a narrow `system` prompt. The Python SDK call below sets both on a Claude Haiku 5.5 worker and leaves the `tools` argument out.

```python
worker = client.beta.agents.create(
    name="Web researcher",
    model="claude-haiku-5-5",
    description="Read-only, fast and low-cost. Brief it with one well-scoped question.",
    system="Answer exactly the question given. Keep findings concise and cite a source URL or file path for every claim.",
)
```